**The cluster work is finished: my EKS pod has its projected token mounted. What has to exist on Anthropic's end before it can reach the Claude API?**

Three resources make up the Anthropic side of Workload Identity Federation: a federation issuer (your cluster's OIDC issuer), a service account, and a federation rule that maps matching tokens to that service account. The Claude Console has a wizard that creates all three. Open the Workload identity page at `platform.claude.com/keys/workload-identity`, click **Connect workload**, then select the **AWS** tile. It takes you through registering the issuer, creating the service account and creating the rule. You can also send the same values to the Admin API instead of typing them into the wizard. Your account needs permission to create these resources in your Anthropic organization.